Aisha inherited a contract-tagging service that was built a while ago and still runs on a Claude model one generation behind. Asked to trim the bill, she plans to move down to a cheaper tier.

There is another option on the Claude API to test first: moving up to the newer model and lowering `effort`, the parameter that scales how many thinking and tool-use tokens the model spends. For a product that is a generation behind, this can be the cheapest change. Per-token price is not per-task cost, and a newer model that finishes in fewer turns can cost less end to end.

The saving is possible rather than certain, so she measures it. She runs her eval (a test set with a quality bar) on the newer model at lower `effort`, after checking which levels that model supports, and compares cost per task before stepping down a tier.